**Writing an on-call handoff when your admin hasn't enabled plugins you want**

An engineer whose admin manages plugins can still have Claude Cowork write an on-call handoff brief before a relevant plugin becomes available. A prompt asking Cowork to cover the shift's pages, support escalations and deploys works on its own. What the engineer goes without is a head start: incident-and-ops skills such as `/standup`, already structured for summarizing a shift from the alert stream. Those skills ship in the Engineering plugin, an optional setup step for this task.